A sandbox that exists for just one session needs an entrypoint that serves that session and then stops. It has no reason to read the queue, since the work item has been claimed beforehand, which is what `ant beta:worker poll` does. In self-hosted Claude Managed Agents (beta), the `ant` CLI offers a command for this role: `ant beta:worker run`, which processes the single claimed session and exits afterward.